A researcher whose earlier work was done in Anthropic's standalone science desktop app can move it over by visiting claude.ai/move-claude-science and adding it to Claude. That step is needed because the desktop app has closed. The product it delivered, Claude Science, has moved into Claude itself, and the way to use it now is to turn it on there.